**Q: What selects the speed on Claude in Microsoft Foundry? I want Claude Mythos 5.2 running in fast mode there.**

The deployment does. On Microsoft Foundry, fast mode (the premium option for faster output from the same model) comes through its own model IDs instead of a request field. For Claude Mythos 5.2, send your requests to a deployment of `claude-mythos-5-2-fast` and don't include `speed` in them.

The same pattern covers two other models:

| Model | Fast mode model ID on Foundry |
| --- | --- |
| Claude Mythos 5.2 | `claude-mythos-5-2-fast` |
| Claude Opus 5.5 | `claude-opus-5-5-fast` |
| Claude Fable 5.2 | `claude-fable-5-2-fast` |

A Foundry deployment returns an error for any `speed` value it doesn't support, even when the underlying model supports that speed.